**The MSIX `LocalCache` folder**

`%LOCALAPPDATA%\Packages\Claude_pzs8sxrjxfjjc\LocalCache\` can hold a user's data when Claude Desktop on third-party (3P) is installed on Windows with the MSIX installer. The data can be in `Local\Claude-3p\`, or in `Roaming\Claude-3p\` for data from versions earlier than 1.5186.0. An uninstall or a reset of the MSIX package can delete the data in these folders, so back it up first. Data at `%LOCALAPPDATA%\Claude-3p\`, including sign-ins, stays on the device after an uninstall or a reset.